A stop reason can flag a response that failed to match its schema, but this signal is described only for models later than Claude 5.5. Such mismatches are rare, yet possible. The structure that the response should follow may have been written as a type in the developer's language or as a JSON schema, since both forms are accepted by JSON outputs, the Claude Platform feature that sets the format of Claude's response.